Polling trouble on a Claude Code self-hosted runner, the process that runs cloud sessions on your own machines in the Team and Enterprise public beta, calls for two Prometheus alerts. One fires when more than 60 seconds have passed since a poll last succeeded, which `claude_code_self_hosted_runner_last_poll_age_seconds` measures. The other fires on any nonzero five-minute rate of PollWork failures. Those failures accumulate in five series, present as soon as the process starts, with `error_kind` set to `transport`, `timeout`, `5xx`, `429` or `4xx`. The counter is `claude_code_self_hosted_runner_poll_errors_total`:

```
rate(claude_code_self_hosted_runner_poll_errors_total[5m]) > 0
```